An automated ticket routing system built with Claude should account for more than user intent, which is the purpose behind a customer's ticket. Urgency, customer type, SLAs (service level agreements) and language are examples of other factors that might influence both where a ticket goes and how it is prioritized. These additional criteria deserve consideration while the system is being built.